**A Conversation at Onboarding: Which Fable, Which Mythos?**

*A new engineer is starting a project on the Claude API and asks a senior teammate about model IDs.*

**New engineer:** The brief says to build on the most capable model. I see several IDs with "fable" and "mythos" in our repositories.

**Teammate:** "Most capable model" means Claude Fable 5.2, so write `claude-fable-5-2`. You would use that same ID if the brief said "most powerful", "fable 5.2" or just "fable".

**New engineer:** Could I try Mythos too?

**Teammate:** That depends on the organization. When people say "mythos" or "mythos 5.2", the ID is `claude-mythos-5-2`, and it is limited to verified organizations. An organization that isn't verified uses `claude-fable-5-2` in its place.

**New engineer:** The search service has `claude-fable-5-1` in its config. Is that broken?

**Teammate:** No. Fable 5.1 is the previous version and is still served, and so is Mythos 5.1, whose ID is `claude-mythos-5-1`. For something new, prefer the 5.2 models: `claude-fable-5-2`, or `claude-mythos-5-2` for a verified organization.

**New engineer:** One old script just says `claude-fable-5`. I assumed the last digit had been cut off.

**Teammate:** It's a complete ID. Fable 5 is `claude-fable-5` and Mythos 5 is `claude-mythos-5`. Those are the older versions, and they are still served as well. For new work that would otherwise have used either of them, the preferred model is `claude-fable-5-2`.

**New engineer:** So my project gets `claude-fable-5-2`, and the existing 5.1 and 5 references are still valid.

**Teammate:** Yes. Copy the ID exactly, since an incorrect one causes an API error.